After a Claude Enterprise administrator revokes or disables the organization's key, or while that key is unreachable, reviewers can still list on-machine sessions and fetch their metadata, but affected transcript pages from `GET /v1/compliance/apps/sessions/local/{session_id}/messages` return 503 Service Unavailable in place of content. The Compliance API does not mark those messages `not_captured`. The cause is customer-managed encryption keys: local session transcripts are encrypted under the organization's key and are returned normally whenever it can be used.